# Questions developers ask when first testing an MCP server in Claude

**Where is the staging environment for connectors?**
There isn't one. Before submitting a server to the Connectors directory, you add it to Claude by its URL as a custom connector and test against the real client, in production.

**How can I see what Claude knows about my tools?**
Go to the connector's page and find **Tool permissions**. All the tools your MCP server advertises should be there, each under the name and with the description you gave it. This text matters because it is what Claude reads when it decides to call a tool.

**What counts as an end-to-end test?**
One real tool call, checked on both sides. Enable the connector in a chat through **+ > Connectors**, then make a request that needs one of its tools. Claude asks before making the call, and you approve it. Afterward, look at your server to see that the request came in with the expected arguments, and look at the chat to see that the result reads well.

**My MCP App is open and Claude shows Unverified. Did I break something?**
No. An MCP App is the interface your server shows inside Claude, and while it's open Claude can put the **Unverified** mark on a custom connector. The mark can show up in the conversation, in the side panel, and in full screen. Its meaning is that Anthropic hasn't verified the connector, and it isn't a report of a server fault.

**Will my users see that mark?**
Anyone who installs the connector from a directory listing doesn't see it.